**I've never built anything for Zoom before. I have a Zoom account, but what do I click first to get an app started?**

The Marketplace reference in the Zoom plugin, a partner-built Claude plugin in Anthropic's knowledge-work-plugins repository, lays out five opening steps in the Zoom App Marketplace, the portal where Zoom apps are created, configured and published:

1. Go to marketplace.zoom.us.
2. Sign in with your Zoom account.
3. Click **Develop** → **Build App**.
4. Choose an app type.
5. Configure the app settings.

So once you are signed in, the first click is **Develop**, followed by **Build App**. In this order, the app type is chosen before the settings are configured.